Buried in a film festival's synopsis-translation script is a lookup table of phrases such as "too many" and "invalid". When a Claude call fails, the script searches the failure's wording for each phrase to decide what happened.

Error messages from the Claude API should never be checked by string matching. The TypeScript SDK throws typed exception classes, available on the `Anthropic` default import, and `instanceof` tells them apart inside a `catch` block:

```typescript
import Anthropic from "@anthropic-ai/sdk";

const client = new Anthropic();

try {
  const response = await client.messages.create({
    model: "claude-opus-5-6",
    max_tokens: 16000,
    messages: [{ role: "user", content: "Translate this synopsis into French: ..." }],
  });
} catch (error) {
  if (error instanceof Anthropic.AuthenticationError) {
    console.error("Invalid API key");
  } else if (error instanceof Anthropic.RateLimitError) {
    console.error("Rate limited - retry later");
  } else if (error instanceof Anthropic.APIError) {
    console.error(`API error ${error.status}:`, error.message);
  }
}
```

The phrase table can go. The checks run from most specific to least specific, with `Anthropic.APIError` last, because the other classes extend it.